Someone who belongs to more than one Claude Console organization picks one during the first `ant auth login` under a profile, and the `ant` CLI reuses that choice for the profile's later sign-ins. Pointing that profile at another organization is done by changing the setting and then signing in again. The key to write is `organization_id`, passed to `ant profile set`, whose writable keys include `scope` and `client_id` as well.